`windows-install` is the setup command for Anthropic Sandbox Runtime (srt) on Windows, where support is alpha. It is run once per machine and self-elevates, showing one UAC prompt:

```powershell
npx @anthropic-ai/sandbox-runtime windows-install
```

The command is idempotent. Running it again rotates the password of the `srt-sandbox` account, the local user that sandboxed commands run as, and reconciles the machine-wide Windows Filtering Platform (WFP) filter set.